**Briefing for estimators: what `quote-build` takes from Claude for Manufacturing onboarding**

The `quote-build` skill in the Claude for Manufacturing plugin depends on two groups of values that the `onboarding` skill captures during setup: machining data for hours and commercial rates for pricing.

**Hours (Step 7).** Expect questions on:

- machine classes, each with its work centers, cell, setup hours and tool-change time;
- cutting data by material and tool class, given as SFM and chip load, or alternatively the name of the plant's Fusion tool library;
- the variance-flag threshold;
- the stale interval for cost history.

A routing or asset export supplied in Step 2 or 3 answers most of these, leaving you to confirm or correct.

**Measured or assumed.** Setup and tool-change figures always carry one of two labels:

```
basis: measured
basis: assumed
```

A ballpark from an estimator gets the second label and is never recorded as plant data. According to the skill, a 36% gap in hours was once explained by a 0.5-minute tool change that had been assumed, and no one could tell it was a guess.

**Prices (Step 10).** The commercial rates are the labor rate, the burden rate, the margin rules and the downtime cost per hour. Claude is told to capture the numbers themselves, not a note of who holds them, so that neither `quote-build` nor `daily-production-report` has to ask again. The complete handling rule is in `shared/secret-config.md`.

**Margin.** No JSON is required from you. Claude asks in everyday terms for the margin the plant usually quotes at and for any customer or kind of job where it differs. It then records the answer in the `MFG_MARGIN_RULES` JSON shape as a default with `by_customer` and `by_job_type` overrides.